Before going on leave, the developer of a pest-control chain's internal visit-notes summarizer writes handover instructions for whoever sees Anthropic's answer to the company's pending application. That application is for Enterprise Frontier Safeguards (EFS, in beta), and its page in the Verification Portal, Anthropic's site for applying to programs, reports one of four outcomes:

- **Approved**, with **Finish setup**: continue to setup.
- **You're approved**, with **Set up organizations**: the EFS terms aren't open to the company, so click **Contact support** about EFS.
- **Setup isn't open for this organization yet**: approval came through, but this organization can't accept the terms. Click **Contact support**.
- **Not eligible yet**: Anthropic didn't approve the application, or the approval ended.

Three of the four outcomes are approvals, so the handover note tells the colleague to read the exact wording and the button beside it.